Tool use addresses Claude's lack of current information by establishing a structured way for fresh information to move between Claude and an application. Claude makes a request for the information it is missing, and the application supplies it. Because of this request-and-receive arrangement, Claude is no longer confined to its training data, which by default is the only information it has.